**After signing up for Claude Platform on AWS, none of our workspaces or Claude Console settings were there. Did something fail to sync?**

Nothing failed, because nothing syncs. Each Claude Platform on AWS sign-up provisions a brand-new Anthropic organization bound to your AWS account. That organization is separate from every other Anthropic organization your company has, and this holds even for a Claude Enterprise organization procured through AWS Marketplace.

API keys, workspaces, and Claude Console settings from the older organization don't carry over. You need to rebuild access and configuration yourself: create workspaces in the new organization, reapply the settings you want, and switch your applications to Claude Platform on AWS authentication.